A bad credential, a network or sandbox that blocks the app from the model, or requests the model rejects could all go unnoticed until a full eval run is well under way. A small trial run surfaces them first. When that trial fails, Claude halts and works through the cause with the person instead of experimenting alone with different models or request shapes. Anthropic's single-agent-loop-kit skill calls this trial the probe and places it in the baseline step.